An `exp` claim in the token, or `expires_in` in the OAuth token endpoint's reply, matters for token storage on a self-hosted Claude Managed Agents server that uses the `oauth_exchange` supplier for short-lived model gateway tokens. When both are absent, the server still sends the token to the gateway, but it doesn't keep it. The next model call therefore needs a new token, and so does each call after that.